**Q: A sister company in our Enterprise Grid has its own Claude organization. In a channel we share with an unpaired workspace, some people get private notices from Claude Tag instead of help, and even my own teammates get refused sometimes. Is something misconfigured?**

That matches how Claude Tag behaves when another Claude organization is paired to a workspace in the Grid. In a channel shared with a workspace not paired to any Claude organization, Claude doesn't act on requests from people outside your paired workspaces, or from people whose home workspace (the one Slack lists on their account) is paired to the other organization. Those senders can get a notice only they can see.

Members of your paired workspaces can also be refused, so have them use a channel that belongs to a single workspace.